**Three files copied, one variant left out**

Three Python files make up the code that the Anthropic SDK for Python copied from httpx-aiohttp: `__init__.py`, `client.py` and `transport.py`. They came from the `src/httpx_aiohttp/httpx2/` folder of the source distribution published as `httpx_aiohttp-0.2.0.tar.gz`. Anyone searching the SDK's vendored directory for the upstream httpx-1.x variant will not find it, because the copy was limited to the `httpx2` variant.